`input.target` and `input.tab_id` are all that the `left_click` member uses in Anthropic's example driver for Claude's browser toolset, in beta in the Python and TypeScript SDKs. The member clicks the target in that tab through `self.backend`, your browser wrapper, and returns nothing. The model, `claude-opus-5-6` in the example, reads "Clicked." as the result. TypeScript drivers keep the same snake_case name, `left_click`.

```python
def left_click(
    self, context: BetaToolsetCallContext, input: BetaBrowserLeftClickInput
) -> None:
    self.backend.click(input.target, input.tab_id)
```